**Comparable Companies in the initiating-coverage report**

Comparable Companies is a valuation part of the report that Task 5 of Anthropic's initiating-coverage skill assembles, as described in the anthropics/financial-services repository. It has five elements. The first is the rationale for selecting the 5-10 peer companies. The second is a statistical summary giving max, 75th percentile, median, 25th percentile and min. Third comes the reason for the chosen multiple among EV/EBITDA, EV/Revenue and P/E, where EV is enterprise value and P/E is price to earnings. A justification for any premium or discount and a value per share complete it.